`compose-outreach` is the skill in the Common Room plugin for Claude that drafts personalized outreach in three formats: an email, a call script and a LinkedIn message. The drafts are grounded in Common Room signals and hooks from web search, and they are tailored to the user's company positioning when that is available. The skill can also enroll the contact in the right sequence, with RoomieAI messages that the user can review and edit first.